**Our Amazon Bedrock integration streams Claude responses through `Converse`. Do user profiles cover that, or would we have to migrate?**

No migration is required for that reason. Claude on Amazon Bedrock (`bedrock-runtime`) supports user profiles with the Messages API, `InvokeModel`, and `Converse`, and streaming is included. Your streaming `Converse` calls can therefore carry a user profile ID, the value that attributes a request to one of your end customers.

User profiles also work on the similarly named Claude in Amazon Bedrock (`bedrock-mantle`), so both Bedrock offerings are covered. On either one the ID travels in the request body. With `Converse`, place `user_profile_id` inside the `additionalModelRequestFields` object. Two exceptions apply: omit the ID for Claude Opus 4.1 and for batch inference jobs.